**Zomato in the Claude Marketplace**

Zomato appears in the Claude marketplace with the short description "Fast & easy online food ordering and delivery service." The integration offered there is the Zomato MCP server, the component that brings Zomato's service into a Claude conversation through a set of named tools. The listing says that this server brings India's largest food ordering experience directly into Claude. That ranking is the listing's own claim.

The capabilities that the listing describes follow an order from beginning to end. The first half concerns choosing a meal. Users can discover restaurants near them based on their taste, browse menus that carry up-to-date pricing and ratings, and build a cart, which the listing says takes seconds.

The second half concerns buying the meal and receiving it. According to the listing, users can place orders, track deliveries in real time, and pay securely with QR codes. All three happen in one conversation with Claude.

Together, these halves give six activities: discovery, menu browsing, cart building, ordering, delivery tracking and payment. The listing summarizes them in one sentence: "From craving to doorstep, every step of the ordering journey is collapsed into a single AI-powered workflow." The listing page also has an "Add to Claude" button, which opens in a new tab.